An identity engineer at a manufacturing firm wants an agent's tool calls to act with the permissions of the employee who started the task, using the company's existing sign-in system. He has ideas for changing how authorization works in the Model Context Protocol (MCP) and looks for somewhere to pitch them.

The MCP Enterprise Interest Group (Enterprise IG) wants his requirements, but it does not propose auth protocol changes. It gathers enterprise auth requirements, including identity provider (IdP) integration, On-Behalf-Of (OBO) token exchange flows and Rich Authorization Requests (RAR), and provides them as input to the specification work of the Authorization IG. Overlapping directly with that work is out of scope.

He should therefore bring the Enterprise IG a description of what his deployment needs. The design of the protocol change itself belongs with the Authorization IG.